VM sandboxing, the virtual machine environment for Cognition's AI software engineer Devin, has been rebuilt many times, according to CEO Scott Wu. He told Anthropic that how fast the VM is ready from the moment the agent is kicked off is a really hard problem. The difficulty goes beyond the actual spin-up: the agent has to be ready to go with the latest code, the latest dependencies, and the right repos.